**Questions engineers ask about computing their own Claude token prices**

*The Pricing page could not be fetched. Is there another trustworthy way to get a rate?*

Yes, if the organization has a credential for the Usage and Cost Analytics API (individual accounts have none). Read `GET /v1/organizations/analytics/cost` and `GET /v1/organizations/analytics/usage` over one identical date range, then divide each cost amount by the token count it corresponds to. The quotient is the effective realized rate: what the organization was actually charged per token. Both calls are report reads, not model calls, so they consume no tokens.

*My result is a hundred times larger than expected. Why?*

The `/cost` endpoint reports money in cents. An `amount` of 4200 means $42. Divide by 100 before labelling anything as dollars.

*One service tier works out to a price of zero. Is that traffic free?*

The zero is not a usable rate. Rows whose `service_tier` is `priority` show a token cost of zero in these reports. Remove those rows before dividing; leaving their tokens in a combined denominator would pull the computed rate down.

*We are on a seat-based Claude Enterprise plan. Does the method still work?*

It may not. For those plans, `/cost` and `/usage` both cover usage credits only. When that leaves nothing to derive a rate from, get the current rates from the person who owns the account.

*And if nobody can supply a rate?*

A number recalled from memory is a last resort, used only when someone still wants a figure, and it carries the label "unverified - from memory" every place it appears.